A museum's digital team plans a cataloguing agent on a self-hosted Claude Managed Agents server. Their developer once ran self-hosted sandboxes with workers that woke up on a webhook, and she has pencilled in a week to rebuild that setup.

She may not need to build anything. Workers are the processes that run an agent's built-in tools for an environment, and both the quickstart stack and the Kubernetes Helm charts create an environment and run its workers already. Running your own is only for cases where those fall short.

If the team does need its own, the methods match self-hosted sandboxes: the same `ant beta:worker` commands and the same SDK workers. Her old design is the one exception. Webhook-triggered workers don't work here, because a self-hosted Claude Managed Agents server sends no webhooks.